**Payload diffing for Claude API prompt caching**

Payload diffing locates the change that silently breaks a prompt cache on the Claude API. Log the full JSON body of several consecutive requests, then compare each one with its neighbor. A growing conversation always differs at the end, where the newest turn was appended, and that difference is legitimate. The part to inspect is the overlap: the earlier request's prompt should show up again, byte for byte, at the start of the later one. With `cache_control` markers removed, the first difference inside that overlap is the invalidation point.